Project threads, incognito chats, and Claude Code's cloud scheduled tasks have one limit in common: for now, an MCP tool call in them can't start a long-running task in the background. According to the Claude changelog, these three are among the places where background MCP tasks don't work at present.